**Q: Our Owner allowed registry.example.com for everyone's personal environments, so why can't my Claude Code cloud session in the team's shared environment reach it? We have the unified HIPAA configuration applied.**

With the unified HIPAA configuration applied, the two kinds of cloud environment get their domains separately. A cloud environment holds the network access, variables, and setup script that a Claude Code cloud session runs with. Domains allowed for personal environments, such as **Default**, don't carry over to sessions in a shared environment, which is one an Owner creates for the organization.

Send an Owner the domain and the name of the shared environment, and ask them to allow the domain in that shared environment itself. Once the Owner has saved the environment, start a new session in it.